**Thinking with tool use: four points to handle**

Thinking with tool use combines Claude's reasoning with a tool loop, the run of Claude API requests in which Claude calls tools and gets results. A developer has four matters to account for:

- which blocks the application sends back to the API
- changes made during a turn
- tool choice
- where the thinking appears

Cost follows the usual thinking rules. New thinking is billed as output tokens, and thinking blocks from earlier turns that stay in the context are billed as input tokens.